**Finding the one attachment that was dropped**

Sam's insurance-claims tool sends messages with many images and documents to Claude Managed Agents (beta, Claude API). When the agent skips one, his team resends attachments one at a time to find it.

The `session.error` events from `GET /v1/sessions/{session_id}/events` can point to it directly. The types `media_download_failed_error`, `media_processing_failed_error`, `image_dimensions_too_large_error` and `file_not_found_error` each carry `event_id` (string or null) and `content_index` (number or null).

On `media_download_failed_error`, `event_id` is the `id` of the event whose `content` holds the block, and `content_index` is the block's zero-based position in that `content`. A `content_index` of 2 therefore identifies the third block. `event_id` is null when the event is not known, and `content_index` is null when the position is not known, so Sam's lookup code checks both for null before indexing.